"How Anthropic secures its agents" sets out the company's view that giving an agent real access means planning for three things: overreach, hijacking and misuse. Anthropic holds that human approval alone won't catch all three. For that reason it starts from what it calls a harder assumption, which is that any single layer can fail.